**I've edited a value in the Argo CD Application for our Claude Enterprise MCP tunnel. What comes next?**

Start a manual sync of the Application. Then watch the rollout with these two commands, in order:

```bash
kubectl -n mcp-tunnel rollout status deployment/mcp-tunnel
kubectl -n mcp-tunnel get pods -l app.kubernetes.io/component=gateway
```

That is the whole Argo CD flow for a values change: edit, sync, watch. The change is complete when no old pod remains and each new pod is Ready, meaning connected to Anthropic. If the install has another name, use it instead of `mcp-tunnel`. Take extra care before syncing an egress policy or other `networkPolicy` edit, since it applies to running pods immediately and a wrong egress rule cuts their connections before any rollout check.